Halfway through planning a ski trip for her family, a customer has already swapped the gloves. Now she wants a cheaper jacket for her son, and she does not want the gloves reverting. A minute later she writes, "Add the kids' stuff."

Both moments are covered by the `planning-goals` skill in the shopping agent of Anthropic's anthropics/commerce-agents repository. A change to one step touches that step only. The rest of the plan, including the customer's earlier edits, stays as it was, and Claude presents the plan again after the change. Once the customer says add, buy or check out, Claude puts in the set they named, whether a step, an item or the whole plan, and says in one line what went in. Here that means the children's items and nothing more.